**Are my shared chats still tied to my email when Anthropic uses them?**

*I opted in on my Claude Pro account. Does my email address travel along with the conversations?*

No. When you allow Anthropic to use your chats and coding sessions to improve Claude, it automatically de-links them from your user ID, for example your email address, before Anthropic uses the data. This applies to consumer plans such as Claude Free, Pro and Max, and to Claude Code sessions run from accounts on those plans. De-linking separates the data from your account identifier. For sensitive data, Anthropic additionally uses tools and processes derived from its privacy-preserving analysis work to filter or obfuscate it.